Two coordinators at an academic research center are each starting a trial protocol. One has the center's own Markdown layout and wants it used, while the other is content with the defaults. Both ask how their choice gets recorded.

In the clinical-trial-protocol skill from Anthropic's anthropics/healthcare GitHub repository, initialization offers an optional custom protocol template in .md format. The choice is stored in the `user_provided_template` object of `waypoints/intervention_metadata.json`:

```json
"user_provided_template": {
  "provided": true or false,
  "file_path": "Full path to the user-provided template file (if provided)",
  "file_name": "Original filename (if provided)",
  "notes": "Any notes about the template source"
}
```

For the coordinator who drags in a file, the object records the full path and the original filename, and `notes` can describe where the template came from. For the one who types 'skip', the skill tells Claude to set `provided` to `false` and omit `file_path` and `file_name`. That project uses the default templates in the `assets/` folder.